`VoyageEmbeddings`, a LangChain class (langchain-community 0.0.27, Python) that creates embedding vectors with Voyage AI models, serves two jobs in the Claude Cookbook tutorial "Claude RAG agents with LangChain v1", published March 14, 2024. `embed_documents` takes a list of document chunks while the Pinecone index is being filled. `embed_query` takes one search string when the Claude agent's tool retrieves content.

```python
from langchain_community.embeddings import VoyageEmbeddings

embed = VoyageEmbeddings(voyage_api_key=VOYAGE_API_KEY, model="voyage-2")
embeds = embed.embed_documents(texts)  # indexing: list of chunks
xq = embed.embed_query(query)          # retrieval: single query
```